A trade-show project was cancelled, and a signage company's script tries to cancel all twelve Claude invitations that went to the temporary crew. Seven succeed and five come back with a 400.

In a Claude Enterprise organization, the Admin API's `DELETE /v1/organizations/invites/{invite_id}` withdraws only a `pending` invite, which deactivates the link in the invitation email. It returns 400 for an `expired` invite, and also for an `accepted` one, where the person has to be removed as a member instead. Checking the status first avoids both errors. In Python:

```python
import anthropic

client = anthropic.Anthropic()

invite_id = "invite_01QrStUvWxYzAbCdEfGhIj"
invite = client.organization.invites.retrieve(invite_id)

if invite.status == "pending":
    client.organization.invites.delete(invite_id)
elif invite.status == "accepted":
    print(f"remove {invite.email} as a member")
```

The Enterprise Admin API key needs `write:members` for the withdrawal and `read:members` for the lookup.